A process server has left a court demand for documents at the front desk of a logistics company, and Priya, the in-house litigation counsel, needs to know by afternoon what it asks for and how to respond.

The `/subpoena-triage` skill is built for this. It belongs to the litigation-legal (Litigation Counsel) plugin in Anthropic's GitHub repository anthropics/claude-for-legal, and it triages a subpoena served on the company. The skill has Claude classify the subpoena, analyze its scope, burden and privilege issues, and cross-check it against the company's portfolio of matters. It then produces three things: an objections framework, a compliance plan and a deadline calendar.

Priya provides the path to the document or drops it into the session. Like every output of the plugin, the triage is a draft for attorney review, not a legal conclusion, so she verifies it and makes the decisions.